**Q: We assign custom RBAC roles. Is that what `organization_role` shows when I list users through the Claude Compliance API?**

No. In the response from the List organization users endpoint (`GET /v1/compliance/organizations/{org_uuid}/users`), `organization_role` is the user's built-in role within the organization, such as `admin`, `developer` or `user`. It is distinct from any custom RBAC (role-based access control) roles that may also be assigned to that person.

A member can therefore appear with `"organization_role": "user"` and hold a custom RBAC role as well. Read the field as the built-in role only, and don't use it to conclude which custom roles a person does or doesn't have.